# Worked Example: Validating a Command's Frontmatter Fields

Level 2 of the testing guide in the command-development skill (plugin-dev plugin, Anthropic's claude-plugins-official repository) is frontmatter field validation. For a Claude Code slash command, it asks whether field types are correct, whether values lie in valid ranges, and whether any required fields are present. The guide's example script for this level is validate-frontmatter.sh.

Suppose `.claude/commands/my-command.md` begins like this:

```yaml
---
description: Test bash execution
model: haiku
allowed-tools: Bash(echo:*)
---
```

The script first isolates the lines between the markers with `sed -n '/^---$/,/^---$/p' "$COMMAND_FILE" | sed '1d;$d'`. Had the file carried no frontmatter, the run would end here with "No frontmatter to validate" and exit status 0.

Next comes the `model` field:

```bash
if ! echo "sonnet opus haiku" | grep -qw "$MODEL"; then
  echo "ERROR: Invalid model '$MODEL' (must be sonnet, opus, or haiku)"
  exit 1
fi
```

The value `haiku` is one of the three accepted names, along with `sonnet` and `opus`, so the script prints "✓ Model field valid: haiku". A value outside that set would stop the script with an error.

For `allowed-tools`, the script reports "✓ allowed-tools field present" without examining the value. A comment in the script notes that more sophisticated validation could be added there.

The short description passes the length test:

```bash
if [ "$LENGTH" -gt 80 ]; then
  echo "WARNING: Description length $LENGTH (recommend < 60 chars)"
```

The threshold and the recommendation are different numbers. Only a length above 80 triggers the message, which advises staying under 60, and it is a warning that does not end the run. A length of 70 would be reported as acceptable.